An app restart or the expiry of the access token is what returns a user to their own account on a managed MCP server in Claude Desktop 20.24353.0 or later. This concerns someone who first signed in with a click and was then moved to the account named by the organization's identity provider. The return follows an administrator switching off `oauth.enterpriseManaged`, labeled **Auto-connect with your identity provider**.